**Can't access this organization** is the title of a claude.ai page that can open after a Claude Tag user selects **Connect Claude account** in Slack. Claude Tag is Claude working in Slack, where people mention it as `@Claude`. The page reads: "You don't have access to this organization or it doesn't meet the requirements for Claude for Slack. Contact your organization admin to request access." The connect link already points at the Claude organization tied to the Slack workspace. Most commonly, the browser is signed in to a claude.ai account that isn't a member of that organization.